`references/schemas.md` is a reference file inside the competitive-analysis skill of the Market Researcher agent plugin, published in Anthropic's GitHub repository anthropics/financial-services. Titled "Schemas Reference", it describes its contents as "Additional table formats not shown in main SKILL.md." It holds three templates: an M&A transaction table, a scenario analysis table and a slide structure. The full path in the repository is:

```
plugins/agent-plugins/market-researcher/skills/competitive-analysis/references/schemas.md
```